`render_feedback` is a Python helper in the Claude Cookbook's example of Outcomes, the rubric-grading feature of Claude Managed Agents (beta). It cleans the `explanation` text of a `span.outcome_evaluation_end` event before printing it. The server wraps that text with an opening that begins "An independent grader found", a per-criterion marker of "(met)", "(partially met)" or "(not met)", and a trailer that begins "Please revise your work". Two `re.sub` calls remove the wrapper and the trailer.

```python
import re

def render_feedback(fb: str):
    s = re.sub(
        r"^An independent grader found.*?:\n\n- .*?\((?:partially |not )?met\): ",
        "",
        fb,
        count=1,
        flags=re.S,
    )
    s = re.sub(r"\n\nPlease revise your work.*$", "", s, flags=re.S)
    print(s)
```